# Worked example: revising a task card for an MCP App in Claude

A developer has mocked up a task card for an MCP App, an interactive interface that appears in a Claude conversation. The first draft has five text sizes, four weights, a different corner radius on each element, filled multicolor icon-only buttons and tight rows. Here is how it changes under Claude's design guidelines.

**Step 1: set up the fonts.** The developer downloads and installs the fonts from https://brand.anthropic.com/typography for local work. Inside Claude, the host client delivers Anthropic Sans at runtime through style variables. The MCP Apps Figma Community File, a starting point for the mockup, uses Anthropic Sans and Anthropic Serif.

**Step 2: reduce the type.** The project name becomes a heading, task names become body text and due dates become captions. Only regular and emphasized weights remain, with emphasized marking overdue tasks. The hierarchy is now clear and the visual noise is gone.

**Step 3: unify borders and open up spacing.** A small set of corner radii and border thicknesses replaces the assortment, so the card feels native to the surrounding UI. Padding becomes generous and tasks are grouped by status. On a narrow viewport the card shows fewer columns, trading density for readability.

**Step 4: redraw the icons.** Each one becomes a single-color outline matched to the host's icon color tokens. The check mark gains a "Mark complete" label, because icons should support understanding and not be essential to it.

**Step 5: verify access for everyone.** The developer confirms that contrast reaches at least WCAG AA, operates every control by keyboard and writes a text alternative for the progress graphic. A final pass tests the card with assistive technologies.